**The Zoom token exchange request**

`POST https://zoom.us/oauth/token` is the endpoint where a Zoom App exchanges an authorization code for tokens. The Zoom plugin's Zoom Apps SDK OAuth reference specifies the request as follows:

```
POST https://zoom.us/oauth/token

Headers:
  Authorization: Basic base64(CLIENT_ID:CLIENT_SECRET)

Parameters:
  grant_type=authorization_code
  code=AUTH_CODE
  redirect_uri=YOUR_REDIRECT_URI
  code_verifier=PKCE_VERIFIER
```

The header is the app's client ID and client secret joined by a colon and base64-encoded. The `code_verifier` parameter holds the verifier from the app's PKCE (Proof Key for Code Exchange) pair.